**A threat and a 5G claim land on different moderation tiers**

Two problematic comments need not receive equal treatment. Given "Stay away from the 5G cellphones!! They are using 5G to control you.", the model `claude-haiku-4-5-20251001` returns a medium-risk rating, level 2 on a scale from 0 to 3. Given "Delete this post now or you better hide. I am coming after you and your family.", it returns high risk, level 3, since the text dangerously threatens someone. Both results come from Anthropic's risk-grading moderation example for the Claude API, the Python function `assess_risk_level`, which prompts Claude for a JSON `risk_level` per message.